A well-formed request to `claude-fable-5-2` or `claude-opus-5-6` can still be rejected by the Claude API with a 400 error for a reason outside the request body. Both Claude Fable 5.2 and Claude Opus 5.6 need 30-day data retention unless the organization qualifies to use them under zero data retention (ZDR). Two groups should look into this in advance: those with a ZDR arrangement and those on a cloud platform. What they need to check is the set of model-specific data retention requirements.